For an output style whose tasks fall outside software development, Claude Code has two mechanisms to weigh, and they treat the system prompt differently. A SessionStart hook, which runs when a session begins, only adds to the default system prompt, whereas a subagent changes it. The subagent is the better fit for such a style, according to a note in the README of the Explanatory Output Style plugin in Anthropic's `anthropics/claude-plugins-official` repository.